A hotel revenue manager, Chloé, is shown a rule from the old booking system. The description matches what the software does, but she thinks the software should not do it. She is unsure how to answer, and she has a meeting soon.

Every question in the `modernize-review` command of the code-modernization plugin for Claude Code offers three options:

- **Right**: the rule is correct and wanted.
- **Wrong, or not wanted**: it misdescribes the code, or the code does this today but should not.
- **Not sure**: it needs a discussion.

Chloé's case falls under the second option. She can also type a note instead of choosing, stating what is right or which question needs answering, and the note is kept in her words. When the meeting comes, she can say to stop, and the command tells Claude to stop.